# Troubleshooting: a Claude Code plugin stays on an old version

**Symptom.** You installed `formatter@your-org` from a third-party marketplace (a plugin catalog, here named `your-org`). A newer version exists, you ran the command below in your shell, and the plugin hasn't changed.

```bash
claude plugin marketplace update
```

**Cause 1: the command refreshes listings only.** Run without a marketplace name, `claude plugin marketplace update` refreshes every marketplace's listing and leaves installed plugins at the versions they already have.

**Cause 2: auto-update is off for this marketplace.** Claude Code updates a plugin automatically only when the marketplace it came from has auto-update turned on. For those marketplaces, Claude Code does a refresh after a session starts and updates the on-disk plugin copies installed from them. Most marketplaces that are neither official nor added from claude.ai start with auto-update off. That group includes third-party marketplaces, the community marketplace, and local development marketplaces, so `your-org` is off unless someone turned it on.

**Fix for today.** Update the plugin directly from your shell, naming both the plugin and its marketplace:

```bash
claude plugin update formatter@your-org
```

Inside a Claude Code session you can do the same by running `/plugin`, opening the plugin on the **Installed** tab, and selecting **Update now**.

**Fix for later versions.** Turn on auto-update for the marketplace. In a session, run `/plugin`, move to the **Marketplaces** tab, select `your-org` so that its menu opens, and switch auto-update on. The same menu switches it off again.